**Q: I set up our company's own storage in the Claude Console a while back. What changes when the bucket belongs to a customer?**

You use the same **Connect storage** dialog box, with two additions for a customer's Enterprise Frontier Safeguards (EFS) bucket. First, select **Use this storage destination exclusively for one of your customers** and pick the customer's user profile. The profile can't be added later, and leaving it out lets other customers' data end up in the bucket. If the checkbox doesn't appear, cancel and register the bucket with the Admin API. Second, at the **Create in AWS** step (Amazon S3) or the **Create in Google Cloud** step (Google Cloud Storage), give your customer what the step shows.